Password-locked PDFs arrive often at a construction firm, sent over by subcontractors, and a developer must decide whether the upload filter for Claude should let them in.

If such a PDF has no readable label, the Inference hooks file frame (file checks are a beta, Claude Enterprise feature that consults the firm's AI security server) reports `sensitivity_labels.type` as `unreadable`: the file can hold a Microsoft Purview label, but Anthropic couldn't read one. Either decision costs something. Denying `unreadable` also blocks old Office files with no label, encrypted newer Office files and password- or key-protected PDFs without a readable label, and files unreadable for other reasons, such as damage. Allowing it opens a way around the label rule, because a person can produce this answer, for example by encrypting the file. The firm's rule has to state a choice for `unreadable` explicitly.